**Three arguments that put trace context on a raw Claude API request in C#**

Writing OpenTelemetry trace context into a Claude API request made over raw HTTP or a non-Anthropic client takes three inputs. First comes what to send: the current `Activity`'s context (`default` if there is none) along with `Baggage.Current`, wrapped in a `PropagationContext`. Second is the request object that will carry it. Third is a lambda that adds one header per key and value. All three go to `Inject` on a new `TraceContextPropagator`.

```csharp
new TraceContextPropagator().Inject(
    new PropagationContext(Activity.Current?.Context ?? default, Baggage.Current),
    request,
    (carrier, key, value) => carrier.Headers.Add(key, value));
```